**From task to tab in the MCP Inspector web client**

Calling a tool with filled-in arguments, after browsing its schema, and inspecting the result requires a server with the `tools` capability, which brings up the Tools tab of the MCP Inspector web client. Previewing the messages a prompt generates from supplied arguments needs `prompts` and takes place under Prompts. Browsing, reading or subscribing to a resource needs `resources` and uses the Resources tab. Watching `notifications/message` output needs `logging`; that output, plus a level control suited to the legacy or modern protocol era in use, is found under Logs.